# Annotated request: an early trigger with the Python SDK

The call below enables threshold compaction on the Messages API for Claude Opus 5.6. With this feature, the API summarizes older context once the input reaches a chosen token count.

```python
client = anthropic.Anthropic()
messages = [{"role": "user", "content": "Help me plan a database migration"}]

response = client.beta.messages.create(
    betas=["compact-2026-01-12"],
    model="claude-opus-5-6",
    max_tokens=16000,
    messages=messages,
    context_management={
        "edits": [
            {
                "type": "compact_20260112",
                "trigger": {"type": "input_tokens", "value": 50000},
            }
        ]
    },
)
messages.append({"role": "assistant", "content": response.content})
```

**The `betas` line.** Threshold compaction is a beta feature on select models, and `compact-2026-01-12` is the header that the Messages API requires for it. The dashed header name differs from the underscored edit type, `compact_20260112`.

**The `trigger` line.** Here 50,000 is the earliest possible point, because lower values aren't allowed. Deleting the line would move the start of compaction to the default of 150,000 input tokens.

**Data handling.** The feature is eligible for zero data retention, subject to restrictions on Covered Models, and compaction results are returned and round-tripped statelessly through the API response. It is not eligible for HIPAA.

**If `tools` are added later.** Claude Opus 5.6, as the requested model, may then occasionally call a tool in place of summarizing, which yields a `compaction` block with `content: null`. Setting `instructions` to a prompt like this one prevents it:

```text
Summarize the transcript inside <summary></summary> tags. Include relevant information in the summary for continuing the task in the next context window. Do not call any tools while writing this summary; respond with text only.
```

Message threads are the exception, as they don't accept `instructions`.